How can a support manager tell whether Claude should take on part of the workload? Look for these signs: customers send many similar questions, answers must be pulled together quickly from lots of information, help has to be available at all hours, query volume jumps during peak periods, and the brand should sound the same in every chat. Anthropic's customer support agent guide treats these five conditions as key indicators that an LLM such as Claude should automate portions of the support process.